To stop a 5-minute Claude prompt cache from expiring during a pause, replay the last Messages API request and ask for zero output tokens. Streaming has to be removed because a `max_tokens: 0` call cannot stream, and the prefix must stay byte-identical. This shell command uses `jq` for the two edits and cURL to send:

```bash
jq '.max_tokens = 0 | del(.stream)' last_request.json | \
  curl https://api.anthropic.com/v1/messages \
    -H "x-api-key: $ANTHROPIC_API_KEY" \
    -H "anthropic-version: 2026-10-21" \
    -H "content-type: application/json" \
    --data-binary @-
```

The result, which renews the cache for barely more than a read and returns nothing generated, is the pre-warming or keep-alive request.